# Questions and answers: streaming with the Anthropic PHP SDK

**How does a PHP application stream a Claude API response?**

It calls `createStream` on `$client->messages` and iterates over the result. The SDK streams using Server-Sent Events (SSE), and each pass through the loop receives one event. This example prints each event's `type`, with `Model` being `Anthropic\Messages\Model`:

```php
$client = new Client();

$stream = $client->messages->createStream(
    maxTokens: 1024,
    messages: [['role' => 'user', 'content' => 'Hello, Claude']],
    model: Model::CLAUDE_OPUS_5_6,
);

foreach ($stream as $event) {
    echo $event->type . PHP_EOL;
}
```

**Does every HTTP client stream properly?**

No. The client has to return the response body incrementally. One that buffers the body makes the `foreach` loop yield all events in a single burst after the response completes.

**What should I do if events arrive in one burst?**

Two remedies exist. Install Guzzle, or provide a streaming-capable client that implements PSR-18, a PHP HTTP client standard, through the `streamingTransporter` request option.

**How long can a stream stay silent?**

Once started, a stream fails by default after 5 minutes with no data. Setting the `streamIdleTimeout` request option, in seconds, changes the limit.

**How can I learn why a connection failed or timed out?**

Catch `Anthropic\Core\Exceptions\APIConnectionException` and call its `getPrevious()` method. The return value is the underlying exception if there is one and `null` otherwise, so check for `null` before using it.